While scripting deployments in Microsoft Foundry for an insurance-claims summarizer, a platform engineer needs the exact names of the Claude models that generate output at the higher speed. Guessing a name is not an option in an automated setup.

Fast mode on Claude in Microsoft Foundry uses dedicated model IDs, each formed by adding `-fast` to the regular ID:

| Model | Fast mode model ID |
| --- | --- |
| Claude Opus 5.5 | `claude-opus-5-5-fast` |
| Claude Fable 5.2 | `claude-fable-5-2-fast` |
| Claude Mythos 5.2 | `claude-mythos-5-2-fast` |

The summarizer then sends its requests to a deployment of one of these models without a `speed` field, since on Foundry the deployment sets the speed. Fast mode delivers up to 2.5x higher output tokens per second at premium pricing, and the model's intelligence and capabilities are unchanged.